DoorDash ran into new problems as more code was shipped, co-founder and CTO Andy Fang said in Anthropic's Office Hours interview with Boris Cherny. People complained about how long code takes to get merged, and many processes in CI/CD (continuous integration and delivery) needed to be reimagined or overhauled. The company invested in AI code review agents to make reviewing easier. Fang said that with so much code, people were "kind of just rubber stamping the code reviews," based on whatever the agent told them.